**No word-for-word transcript of the reasoning**

A developer hoping to log exactly what Claude thought before it answered will find that the Messages API doesn't return that text in readable form. The most it provides is a summary, and by default it provides an empty string. Either one appears in the `thinking` field of a thinking block, the content block that precedes the answer. To receive the summary from a model such as `claude-opus-5-6`, the Python request uses:

```python
thinking={"type": "adaptive", "display": "summarized"}
```